**When is a 404 from the Compliance API's Security posture endpoint worth a human's time, and how often should we raise it?**

Raise it once, when an organization that has returned a 200 then returns a 404 on several runs in a row of your daily check. An organization that the endpoint does not serve returns a 404 on every run, which is a different case.

First ask someone with access to the Security posture page whether the page was turned off for the organization. If it was not, contact your Anthropic representative. The organization might have been deleted, or your access, Security posture, or the endpoint might have ended for it.